**Q: Graders want to see the HTML emails our Claude app produced, rendered, on my eval page. Can I drop each one into a `<div>`?**

Not in a `<div>`. A hand-written eval or hillclimb page has exactly one way to show HTML that a model wrote: an `<iframe>` whose `sandbox` attribute contains no `allow-` flags at all. The HTML goes in the `srcdoc` attribute, escaped the same way as any other attribute value. For a model output of `<h1>Welcome</h1>`, the generated markup looks like this:

```html
<iframe sandbox="" srcdoc="&lt;h1&gt;Welcome&lt;/h1&gt;"></iframe>
```

Run the output through the page's one escape function when building `srcdoc`, and leave the `sandbox` value free of flags.